Training, liability and model changes, described as the highest-risk AI governance items, go contractually unprotected when an AI-powered service is sold under general service terms with no AI provisions whatever. For a use case in the Elevated or High tier, that absence earns a 🔴, the Critical rating under which deployment should not proceed without resolution. Claude is told to report this finding by the vendor-ai-review skill in the ai-governance-legal plugin of Anthropic's claude-for-legal repository.